# Troubleshooting streamed events in the Anthropic Ruby SDK

These entries concern `client.messages.stream`, which returns a stream of events in the Anthropic Ruby SDK.

**No tool input appears until the whole response is done.** The SDK offers three approaches to tools, the external functions that Claude can call: manual handling, streaming tools, and the auto-looping tool runner, which is in beta. To get tool input as it streams, use the streaming approach: pass `tools:` to `client.messages.stream` and match `Anthropic::Streaming::InputJsonEvent`.

**The logged JSON is only a fragment.** You are reading `event.partial_json`, which holds the incremental JSON. The full JSON so far is in `event.snapshot`.

**The tool calls are still raw JSON.** Take parsed calls from the accumulated message:

```ruby
tool_uses = stream.accumulated_message.content.grep(Anthropic::ToolUseBlock)
```

**Thinking text is missing from the handler.** Thinking arrives in its own event class, `Anthropic::Streaming::ThinkingEvent`. Read `event.thinking` for a String, or `event.snapshot` for all the thinking accumulated up to that point.

**The signature is nowhere on the thinking event.** It comes through a separate class. `Anthropic::Streaming::SignatureEvent` has `event.signature`, the signature from a `signature_delta` event.

This handler covers all three event classes:

```ruby
stream.each do |event|
  case event
  when Anthropic::Streaming::InputJsonEvent
    puts(event.snapshot)
  when Anthropic::Streaming::ThinkingEvent
    print(event.thinking)
  when Anthropic::Streaming::SignatureEvent
    puts(event.signature)
  end
end
```

Both `InputJsonEvent` and `ThinkingEvent` respond to `snapshot`, so confirm which branch you are in. The first gives JSON for the tool input, and the second gives accumulated thinking.